The `fallbackState` key in a request's `requestOptions` is where the Anthropic PHP SDK receives a `BetaFallbackState` object. It is used with `RefusalFallbackMiddleware`, which retries refused `->beta->messages` calls to Claude on providers without server-side fallback support. Create one `new BetaFallbackState()` per conversation and pass it on that conversation's requests. Both classes live in `Anthropic\Lib\Middleware`.

```php
use Anthropic\Lib\Middleware\BetaFallbackState;

$state = new BetaFallbackState(); // one per conversation

$message = $client->beta->messages->create(
    model: $modelId,
    maxTokens: 16000,
    messages: $messages,
    requestOptions: ['fallbackState' => $state],
);
```